**Getting a Claude Code mod from a plain description**

In an interactive session of Claude Code v2.1.287 or later, you can obtain a mod (an event-handling plugin) by saying what you want in your own words:

```text
make a mod that shows the current git branch above the prompt
```

Claude then writes the mod. The built-in skill behind this is `plugin-authoring`. A request for a mod can lead Claude to load it, and running `/plugin-authoring` at the prompt loads it on your initiative.